A startup founder has six loose requests for her product and no wish to decide which coding session should handle each. For one delicate payment change, though, she wants to look closely at the details herself.

Redesigned Claude projects, in beta in Claude Code since September 17, 2026, have two parts that fit these needs: threads, which do the work, and a coordinator, which directs them. Anthropic suggests briefing Claude in the project the way one would brief a chief of staff. Claude then routes the work to new threads or to pre-existing ones. The founder can monitor and guide overall progress in the main project chat. When the payment change needs her attention, she can dive into that individual thread to examine and steer the details.